**Q: Trying to understand how zero data retention relates to Enterprise Frontier Safeguards for our end customers on Claude Platform. Same setup, or two separate things?**

They share one piece and differ in the rest. Zero data retention (ZDR) uses the same mark as Enterprise Frontier Safeguards (EFS), meaning the eligibility mark your platform puts on the customer's user profile. ZDR has its own terms, however, and its own workspace, so ZDR traffic needs its own setup. Since the mark is shared, a ZDR customer's status appears in `programs.efs.status`, even though the field name says EFS. In the C# and Go SDKs, read it as `Programs.Efs.Status`.